At least two Core Maintainers, or alternatively a single Lead Maintainer, must continue sponsoring the leadership whenever the MCP (Model Context Protocol) Governance Working Group fills a Lead position. A vacancy can come from three events: the close of the interim term, a Lead's resignation, or a group decision to create another seat. Eligibility to be nominated extends to every Working Group Member, by self-nomination or by another member's nomination, provided the person meets the Lead criteria found in the Working and Interest Groups documentation.